An engineer on a coding assistant records five quick question-and-answer chats with Claude Mythos 5.1, compares the requests, and finds no history edits. Users still report trouble in long sessions.

The sample missed the risky paths. Preserved thinking, the Claude API check that ties each `thinking` block on Claude Mythos 5.1 to the conversation that produced it, is broken by edits to content already sent. A useful set of captured request bodies includes three particular conversations, where the product has them:

- One long enough to trigger compaction or truncation, where the app summarizes or cuts older turns.
- One that connects a plugin or tool mid-session, which can grow the tool list.
- One resumed from storage or after a restart.

The assistant has all three features, so the engineer records one session of each alongside the ordinary chats.